After asking for a marked-up fix to a retention policy, an in-house lawyer wants to know where the draft will land. He is also anxious that nothing new should appear in the folder that holds the company's approved policies.

In Anthropic's claude-for-legal repository, the regulatory-legal plugin's `/policy-redraft` skill gives Claude a fixed order for this. If a matter workspace is active (a per-matter folder, switched off by default for in-house users), the redraft goes there, under `~/.claude/plugins/config/claude-for-legal/regulatory-legal/matters/<matter-slug>/`. With no active workspace, Claude writes to the current working directory or to a location the user names, so the lawyer can simply state a folder. One place is excluded in every case: Claude is told not to write to the policy library source directory.